The event stream of a Claude Managed Agents (beta) session supports sending events, streaming responses, and interrupting or redirecting the session while it runs. Outcome-oriented sessions, in which the agent iterates toward a defined result, show these uses. An optional `user.message` event directs the agent's work as it progresses. A `user.interrupt` event pauses the current outcome and sets the `result` of the `span.outcome_evaluation_end` event to `interrupted`. Progress arrives as `agent.*` events, such as messages and tool use.